# Support ticket: requests still go to the team gateway

**Customer.** My shell exports `ANTHROPIC_BASE_URL` to point at our gateway, plus an `ANTHROPIC_API_KEY`. For one task I want the Anthropic CLI (`ant`) to use my `personal` profile and skip both. I set `ANTHROPIC_PROFILE=personal` and nothing changed.

**Support.** That is expected. `ANTHROPIC_BASE_URL`, like the `--base-url` flag, overrides the host `ant` sends requests to. Naming a profile through `ANTHROPIC_PROFILE` leaves it in force, along with `ANTHROPIC_API_KEY` and `ANTHROPIC_AUTH_TOKEN`. Pass `--profile personal` instead. From `ant` 2.17.0, that flag makes the request disregard all three variables.

**Customer.** My copy is older than 2.17.0. I installed it with the script on WSL.

**Support.** Running the script a second time upgrades you to the latest release, without sudo. The second form pins an exact version:

```sh
curl -fsSL https://platform.claude.com/install/ant.sh | sh
curl -fsSL https://platform.claude.com/install/ant.sh | sh -s 2.17.0
```

The script also supports Linux and macOS. For colleagues who ask, macOS has `brew install anthropics/tap/ant`, and anyone with Go 1.26.11+ can run `go install github.com/anthropics/anthropic-cli/v2/cmd/ant@latest`.

**Customer.** Upgraded. Now the request fails outright.

**Support.** On 2.17.0 and later, `--profile` fails when the named profile is absent or has not been logged in, and your exported key is not used as a substitute. Check the spelling and log the profile in. Alternatively, hand over a credential with `--api-key-stdin` or `--auth-token-stdin`, which is the one exception to that failure.

**Customer.** Can I do the same for `ant beta:worker`?

**Support.** No. That command ignores `--profile`.